The model picker in an agricultural supplier's crop-planning agent needs a separate allowlist for each platform it deploys to, covering models that can pace long jobs against a token allowance. That feature is task budgets, a beta Messages API option set in `output_config.task_budget` with the `task-budgets-2026-03-13` header. Three platforms can share one allowlist: Claude Models on Google Cloud (Anthropic managed), Claude Models on Google Cloud (Google managed) and Microsoft Foundry (hosted on Anthropic) all list the same 14 models. They are Claude Fable 5.2, 5.1 and 5; Claude Mythos 5.2, 5.1 and 5; Claude Opus 5.6, 5.5, 5, 4.8 and 4.7; Claude Sonnet 5.6 and 5.5; and Claude Haiku 5.5. The developer builds it by copying the 15-model Claude API list and deleting Claude Mythos Preview.